**Handoff note to the next on-call engineer: finding what broke a thinking block**

You will sooner or later see our Claude API agent lose earlier reasoning. It runs on Claude Fable 5.2, one of the models with preserved thinking (others are Claude Fable 5.1, Claude Mythos 5.2 and 5.1, Opus 5.5+, Sonnet 5.5+ and Claude Haiku 5.5). The API compares every replayed `thinking` block with the system prompt, tools and messages that preceded it, and a mismatch drops the block or returns a 400.

Start in the request log. Each row has the conversation id, turn index, count of replayed thinking blocks, HTTP status, request id, and the error text for any 400. Filter to one conversation and sort by turn.

The same rows carry three kinds of evidence: all `input_transformations` entries (the response's report of affected blocks), the `anthropic-thinking-prefix-mismatch` header when one arrived, and hashes we compute ourselves. We hash the canonical `system`, the `tools` keyed by name, and the `messages` leading up to each replayed block. Expect the header to be missing at times. It is unpublished, can be missed on streamed responses, and may not pass through a partner cloud's proxy. Its absence does not mean nothing broke. Look for the request where a hash changed.

No part of the response names a line of our code, so finish in three steps:

1. If the header is there, read `pattern` and `changed_validated` as hints about where in the request to look.
2. Diff that request against the one before it with `prefix_diff.py` to see what changed.
3. Scan the codebase for whatever writes that change, such as a re-rendered system prompt or a trimmed tool result.